Renée sorts incoming bug reports for a museum's ticketing site. She wants Claude to start, with progress comments, whenever she tags an issue `triage`, and she needs to know whether any tag will do.

By default it will not. In Claude Code Action v1.0, on `labeled` and `assigned` issue events with `track_progress` and a `prompt`, the label must match the `label_trigger` input, whose default is `claude`. The assignee must match `assignee_trigger` if one is set. To use another label, Renée sets `label_trigger` to it:

```yaml
track_progress: true
label_trigger: "triage"
```

If she would rather filter labels in her workflow's `if:` condition, the migration guide says to set an empty value, which accepts any label when a `prompt` is set:

```yaml
label_trigger: ""
```